**Q: Has the engine behind the Aiwyn Tax plugin for Claude been used on real returns? Any numbers?**

The plugin's listing in the Claude marketplace gives one figure: it says that Aiwyn's tax engine has "filed over 1 million returns." Two details are worth keeping straight. First, the number is the listing's own claim about the engine. Second, it describes returns filed by Aiwyn's tax engine, and is not a count of people who have used the Claude plugin. The plugin, Aiwyn Tax (formerly Column Tax), is described as using that engine to estimate your federal and state taxes from tax documents that you give to Claude.